A compensation researcher merges staff lists from a bank and a software company and finds many people with the same senior-sounding title. Her matching script treats them as equals, and she suspects that is wrong.

Aura Intelligence ran into this problem before it adopted AI. According to Anthropic's case study, Aura categorized roles with basic manual lookups and fuzzy matching, a method that pairs text by approximate similarity. That approach couldn't capture industry context. The case study's example is the Vice President: at a bank the title typically means a mid-level position, while in tech it indicates senior leadership. Facing 200 million titles and industry pairings in multiple languages, Aura moved to Claude in Amazon Bedrock, and its solution now classifies titles across industries with context preserved.